Bouquet descriptions at a flower delivery app come from packaged instructions that Claude has followed since spring. The developer now wants them better and assumes that maintenance calls for a different process than the first build did.

The process stays the same. Improving an existing Agent Skill on Claude Platform (a `SKILL.md` file of instructions that Claude loads when relevant) continues the hierarchical pattern used to create one. The developer rotates among three activities:

- Working with "Claude A," the expert instance that helps refine the Skill.
- Testing with "Claude B," the agent that has the Skill loaded and performs real work.
- Observing what Claude B does and carrying those insights back to Claude A.

So she hands Claude B today's new arrangements, notes where it struggles or makes unexpected choices, and discusses fixes with Claude A. The cycle repeats as new scenarios appear.